A language-tutoring app shrinks long lesson chats by asking Claude for a summary every so often, and the founder wants to know whether those summary requests cost money and whether reusing the summary is charged as another summarization.

The app uses on-demand compaction, a beta on the Claude API (header `compact-2026-09-04`). A Messages API request with `"compaction": {"type": "summarize"}` returns a signed `compaction` block holding the summary. That summarization call is billed like any other request and counts against rate limits the same way, so the tutoring app should budget for it. The response reports its tokens in `usage.iterations`, in the `compaction` entry.

Reuse is different. Each later lesson turn carries the block at the front of `messages`, and sending it back adds no compaction cost.